**TaskProgressMessage and TaskNotificationMessage**

`TaskProgressMessage` and `TaskNotificationMessage` are event types that Claude Code dynamic workflows emit on the Python Agent SDK `query()` stream while the background script runs. The Claude Cookbook's `agent_visualizer` helpers do not cover these two types, so a logger for workflow runs has to handle them itself. Workflows need `claude-agent-sdk` 0.2.90 or later.

```python
async for msg in query(prompt=prompt, options=options):
    if isinstance(msg, TaskProgressMessage):
        print(msg.usage.get("tool_uses", 0), "agent tool calls")
    elif isinstance(msg, TaskNotificationMessage):
        print(msg.status, msg.summary)
```